`USING_ZOOM_VIDEO_SDK_NAMESPACE` is the macro that appears near the top of the complete Zoom Video SDK Linux bot example in the partner-built Zoom plugin. It comes directly after the example's three include lines, which bring in the API, interface and delegate interface headers, and before the `BotDelegate` class is defined.

```cpp
#include "zoom_video_sdk_api.h"
#include "zoom_video_sdk_interface.h"
#include "zoom_video_sdk_delegate_interface.h"

USING_ZOOM_VIDEO_SDK_NAMESPACE
```